**Q: I'm new to this and have a memory store ID in hand. How do I add a new memory to that store on Amazon Bedrock?**

Send a POST request to the store's memories path. In the Memories (Amazon Bedrock) beta API, this operation is called Create a Memory:

```
POST /anthropic/v1/memory_stores/{memory_store_id}/memories
```

Replace `{memory_store_id}` with the ID of the memory store that should hold the new memory. The path ends at `/memories` and carries no memory ID. That ending matters, because a POST to the longer path `/anthropic/v1/memory_stores/{memory_store_id}/memories/{memory_id}` is a different operation, Update a Memory.